Imagine generating a very long report that is expected to run to about 250K tokens with Claude Sonnet 4.6. A synchronous Messages API call cannot deliver it in one response, as its limit is 128K output tokens. The same model can write up to 300K tokens when two conditions are met: the request goes through the Message Batches API, and it includes a beta header. That header's value is:

```
output-300k-2026-03-24
```